A client has hired a freelance designer to study the customers of a furniture rental business and asks, "What will I actually receive?" The freelancer wants a clear list for her proposal.

Four deliverables are named in the user-research skill of the Design plugin, which sits in Anthropic's knowledge-work-plugins repository on GitHub:

- **Research plan**: objectives, methods, timeline and participants.
- **Interview guide**: questions, probes and activities.
- **Synthesis report**: themes, insights and recommendations.
- **Highlight reel**: key quotes and observations.

The skill's stated purpose is to help plan, execute and synthesize user research studies, and the list spans that range. She can copy the four items and their contents into the proposal. When the client asks who will take part and when, she points to the research plan. Recommendations appear in the synthesis report, and customers' key quotes go in the highlight reel.